**Q: Server Card lists more than one remote. Which one does `mcp-inspector --cli --server-card` pick?**

The first one, unless you say otherwise. A Server Card is the JSON document describing how to reach a remote MCP server, and when it lists several remotes the MCP Inspector CLI uses the first if `--transport` isn't given. Add `--transport http` or `--transport sse` to select the first remote of that type:

```bash
mcp-inspector --cli --server-card https://example.com/mcp/server-card \
  --transport sse --method tools/list
```

If the card has no remote of the type you asked for, the run exits `1`. In the command above, that happens when the card lists no SSE remote.